**Q: I've outgrown a one-skill plugin but don't want agents or hooks yet. Is there a mid-size example in Anthropic's create-cowork-plugin skill?**

The standard template in the skill's `example-plugins.md`, in the knowledge-work-plugins repository, fits that description. It is a sample plugin called `code-quality` that combines domain knowledge, user-initiated actions and external service integration. It has three skills, `coding-standards`, `review-changes` and `fix-lint`, and a `.mcp.json` file at the plugin root that configures the connection to an external service.

```
code-quality/
├── .claude-plugin/
│   └── plugin.json
├── skills/
│   ├── coding-standards/
│   │   ├── SKILL.md
│   │   └── references/
│   │       └── style-rules.md
│   ├── review-changes/
│   │   └── SKILL.md
│   └── fix-lint/
│       └── SKILL.md
├── .mcp.json
└── README.md
```

Its manifest describes it as "Enforce coding standards with reviews, linting, and style guidance".